Jess Yan, product manager for Claude Managed Agents, closes her article "Product development in the agentic era" with advice for product managers who have not yet built an agent: building one is where she would start this week. In her words, "The experiments and tools you've always wished existed are a single prompt and a few API calls away."